# How a managed-authorization token exchange is reported in the Compliance API

Enterprise managed authorization, also called auto-connect, authorizes members to an MCP server with an identity assertion issued on their behalf. When a user attempts to obtain an access token this way, the Claude Compliance API activity feed (GET `/v1/compliance/activities`) reports the result as an `mcp_server_managed_auth_token_exchanged` activity. Repeated failures with the same cause may be reported only once until the cause changes.

The activity describes a result in three layers, all of them optional fields.

**`outcome`** is "success" when the exchange worked and "failure" when it was rejected. Beside it, `mcp_server_name` gives the display name that the server had at the time of the exchange, when available.

**`error_type`** is a short classification of a failure. Its values include:

- "authorization_server_rejected"
- "authorization_server_unavailable"
- "identity_provider_rejected"
- "sso_session_invalid"
- "sso_connection_unsupported"
- "connector_scope_not_granted"
- "identity_assertion_refused"

The last two differ from the rest because they are refusals made before any exchange was attempted. "connector_scope_not_granted", for instance, means that the organization's role configuration grants no scopes on this connector. Other requests refused at that early stage are not reported.

**`error_subtype`** narrows the cause further, when a finer classification is available, and its vocabulary depends on who said no. An authorization-server rejection carries the OAuth error code that the server returned, such as "invalid_grant". An identity-provider rejection carries the provider's own error code. A refused identity assertion carries a reason code.

Neither error field is a closed list. Values may be added to `error_type` and `error_subtype` over time, and a consumer should handle any value that it does not recognize as a generic failure.